**Q: "Active (legacy)" sounds contradictory to me. Which is Claude Sonnet 4.6, and should I put February 17, 2027 in my calendar as the day it stops working?**

Both words apply. Claude Sonnet 4.6 has the lifecycle status "Active (legacy)": you can still use it, but it is no longer the current Sonnet model, a place that Claude Sonnet 5.6 now holds.

As for the calendar, February 17, 2027 is the earliest possible retirement date, not an announced shutdown day. Anthropic's commitment is that Claude Sonnet 4.6 will be retired no sooner than February 17, 2027, exactly one year after its release on February 17, 2026. Label the entry "earliest retirement of Claude Sonnet 4.6," and check Anthropic's model deprecations page, which lists lifecycle status and retirement commitments for every Claude model.